**Reviewing a pull request that builds the Anthropic Ruby client with `api_key:` set. Valid, or should I push back?**

The argument is valid. Anthropic's Ruby SDK (the `anthropic` gem) accepts an explicit key in its constructor:

```ruby
client = Anthropic::Client.new(api_key: "your-api-key")
```

Whether to approve depends on why it's there. This form is meant only for cases where the code must inject one specific key. If the author has no such need, ask for the default instead:

```ruby
client = Anthropic::Client.new
```

With no arguments, the client resolves `ANTHROPIC_API_KEY`, `ANTHROPIC_AUTH_TOKEN` or an `ant auth login` profile from the environment, which is the preferred setup for local development. Push back as well if a real key appears as a literal in the source, since keys should not be hardcoded.